Three half-finished wiki pages sit in a field-service dispatch vendor's drafts, one per cloud, each explaining how a client should make an encryption key for use with Claude.

Claude Platform already supplies those instructions. For Enterprise Frontier Safeguards (EFS), which is in beta, the vendor copies or downloads a template named `customer-key-setup.md`, fills in its IDs and sends it to the client. The template covers AWS KMS, Google Cloud KMS and Azure Key Vault.

The work is split in a fixed way. The client creates a new key in its own cloud account and returns the key's details to the vendor. The vendor then registers that key with Anthropic, which uses it to encrypt certain data at rest. This key step is optional.